Asking a user for input mid-tool, in the spec-native way and with a capability check and fallback, is documented in `references/elicitation.md`. Instructions, sampling, roots, logging, progress and cancellation are gathered in `references/server-capabilities.md`. The two primitives that an MCP (Model Context Protocol) server can offer besides tools, namely resources and prompts, are treated in `references/resources-and-prompts.md`. These files come with `build-mcp-server`, a skill that Anthropic publishes in the `mcp-server-dev` plugin of `anthropics/claude-plugins-official`.